Ingrid is a consultant preparing a business proposal about emerging battery technologies. The topic is wide, so collecting material isn't enough. She wants Claude to think carefully about how to approach the subject and also to gather information thoroughly.

She can combine two Claude features: extended thinking and research. Extended thinking lets Claude reason through complex problems from multiple angles, and research collects and synthesizes information from multiple sources across the web and a user's integrations. Together they allow Claude to both plan its approach thoughtfully and execute comprehensive information gathering.

Researching emerging technologies for a business proposal is a typical case for the pairing, and so is analyzing multiple scientific papers for a research project. Ingrid uses both features together and describes her proposal. Extended thinking alone would be the choice only if she wanted no web searching or integrations.